`freeText` is the filter on TRES's `erpInvoices` and `erpBills` queries that the `tres-invoice-bill-matching` skill (TRES Finance plugin for Claude Code) uses for contacts. If the user names a vendor or customer, Claude passes that name as `freeText` rather than relying on the `vendor` or `customer` fields, because the schema has no "resembles" filter. The skill also tells Claude not to match an on-chain recipient address to an ERP contact: contact identifiers from QBO (QuickBooks Online), Xero and NetSuite are internal IDs, never wallet addresses.